**Q: Reviewing a coworker's `provider_config` for a Google Cloud External Storage. What should I check?**

Check four fields. An External Storage is the Admin API record of a bucket used for customer-owned storage in Enterprise Frontier Safeguards (beta), and its Google Cloud configuration looks like this:

```json
{
  "type": "gcp",
  "project_number": "123456789012",
  "bucket_name": "acme-claude-retention",
  "region": "us-east5"
}
```

The `type` must be `gcp`. The `project_number` is the Google Cloud project's number, passed as a string, and Anthropic refuses a project ID there. The `bucket_name` names the bucket that Terraform will create. The `region` must be one supported region from the **Connect storage** list in the Claude Console; dual-regions and multi-regions don't qualify.